Signing out a member with `POST /v1/organizations/users/{user_id}/sign_out` (Admin API, beta, Claude Enterprise) has no effect on API keys. They go on working, and that includes any Admin API key the signed-out person created. An Enterprise Admin API key stops when it is deleted. In claude.ai, open **API** under **Organization settings** and delete it in the **Keys** section of that API settings page. A key that isn't listed there is deleted on the API keys page of admin.claude.com.